# Reference: the features access_policies can gate

Administrators of the Claude Office add-in control features through `access_policies`, described in the claude-for-msft-365-install plugin (anthropics/financial-services). Each statement is `{ effect, action, resource? }`. The `effect` is "allow" or "deny", the `action` is a feature slug or an array of them, and a `resource`, when present, is `{ type, identifiers, description? }` with `type` set to "open_file" or "uploaded_file".

| Slug | What it gates | Notes |
|---|---|---|
| `addin.access` | Whether the add-in runs at all on the open document | The kill switch |
| `file.upload` | Attaching a file to the conversation | The only slug evaluated against `uploaded_file` |
| `skills.authoring` | Creating, editing and uploading skills | Admin-provisioned skills still run |
| `thumbs` | Thumbs up/down feedback and the follow-up prompt | |
| `web_search` | Built-in web search and web fetch tools, plus the user's web-search toggle | Code execution is unaffected |
| `permission_mode.accept_all_edits` | "Accept all edits" and "Skip all permissions" modes | Users return to "Ask before edits"; connector (MCP) "Always allow" choices are unaffected |
| `permission_mode.dangerously_always_allow` | The "Dangerously always allow" button and the "Skip all permissions" mode it switches to | Users move to "Accept all edits", or to "Ask before edits" if `permission_mode.accept_all_edits` is also denied |

Any slug can appear in a statement with no resource, and any slug can be scoped to `open_file`. A slug that the add-in does not know is skipped and reported, which keeps policies forward-compatible.

Scoping to the open document has a timing effect. Once a feature is named in an `open_file` statement, it remains off until the add-in has read that document's sensitivity label, whether or not the document turns out to match. If the label cannot be read, the feature stays off.